**Look before you overwrite a cost code**

Each claude.ai project holds one value per tag key, so it helps to see the existing `cost_code` before replacing it. Reading the project's tags shows that, and it equally confirms a change already made. An empty map, `{}`, means that the project is untagged. With the beta Admin API for Claude Enterprise project tags, the Python SDK method for this is `projects.tags.retrieve`.

```python
client = anthropic.Anthropic()

project_tags = client.beta.organization.apps.projects.tags.retrieve(
    "claude_proj_01KGp4eZNug9ri4kE35RSppq"
)

print(project_tags.tags)
```